Complex documentation for a custom Claude skill does not have to fit in one file. An API reference could go in `REFERENCE.md`, usage examples in `EXAMPLES.md`, common issues in `TROUBLESHOOTING.md` and version history in `CHANGELOG.md`, with no cap on how many such files sit at the top level. Availability is not restricted to `SKILL.md` and `REFERENCE.md`: per the October 15, 2025 Claude Cookbook notebook on custom skills, loading a skill gave Claude access to every root-directory `.md` file.